A fund's reporting lead knows he wants a dashboard from Claude for the quarterly portfolio review but is unsure what to put on it. The example prompt for an interactive artifact, the dashboard that Claude generates in the Create phase after retrieval and analysis, names each component:

```
Create an interactive artifact showing: portfolio summary with weighted returns for each period and performance versus benchmark, individual position cards showing total return, consensus rating, forward P/E, and recent earnings surprise, a waterfall chart showing each position's contribution to total portfolio return, and a scatter plot comparing YTD returns against forward P/E ratios to identify value opportunities. Include drill-down capability for each holding to see detailed performance metrics.
```

That makes five parts: summary, position cards, waterfall chart, scatter plot and drill-down.